Shared access settings for a Zoom Phone user can be added, updated and deleted through three operations of the Zoom Phone API. Deleting one is `deleteUserSetting`, a `DELETE` call. Updating one is `updateUserSetting`, a `PATCH` call. Adding one is `addUserSetting`, a `POST` call. The Zoom plugin's `phone.md` inventory, in the anthropics/knowledge-work-plugins repository, puts all three on `/phone/users/{userId}/settings/{settingType}`.